Twelve months is the minimum deprecation window for a feature of the Model Context Protocol. That floor arrived in MCP specification revision 2026-07-28, together with three named feature states (Active, Deprecated, and Removed) and a registry that lists deprecated features. All three elements were defined by the feature lifecycle and deprecation policy, adopted through SEP-2596.